Imagine an operator who decides that a pending consultation is no longer worth waiting for, but who wants the agent's work to go on. Claude Managed Agents (beta) allows this, because losing the advisor model's guidance never fails the turn: the agent gets a generic notice and continues, whether the consultation broke down by itself or was called off. To call it off, the client sends a `user.interrupt` carrying the advisor thread's `session_thread_id`. Without that ID, the interrupt would halt the whole session.